**Troubleshooting: memory in the Agent SDK workshop's guided demo**

These entries apply to the workshop's company-briefing demo, built on the Claude Agent SDK in Python, with `ENABLE_MEMORY = True` in `config.py`.

**Symptom: a preference stated in the last session is not applied.**

Memory in this demo depends on two parts, so check each one. A tool lets the agent choose what to remember, and a hook (a callback that the SDK fires on a lifecycle event) injects the remembered context automatically.

1. Check the write side. After you state a preference, the console should show a line like this:
   ```
   → calling mcp__memory__save_memory(category='preferences', note='User prefers bullet points over prose paragraphs')
   ```
   Open `memory_store.json` to see whether the note was stored.
2. Check the read side. On the next run, "Loaded memories from previous sessions:" should appear before the agent starts.
3. Check what was assembled. From the repo root, run:
   ```bash
   ./workshop demo --show-prompt
   ```
   The flag dumps everything that the SDK built from your config: the prompt, allowed tools, sub-agent definitions and hooks. Look for the memory tools among the allowed tools and for the hook among the hooks.

**Symptom: an old preference keeps shaping new briefings.**

Saved memories persist through terminal restarts, so reopening the terminal does not remove them. Run `./workshop reset` to clear the saved memories, and the agent forgets them on its next run. Deleting `memory_store.json` has the same effect.

**Symptom: it is unclear what a toggle changed.**

Run the demo with `--show-prompt` once per stage and compare the dumps. They show exactly what the model sees, and the context grows as each toggle is switched on.